An open pull request with nothing in the Claude Code footer, neither badge nor advice, is what you see when a token is missing for a GitHub host other than github.com or the GitHub Enterprise host in `GH_HOST`. Those two kinds of host behave differently: lacking a token, Claude Code points at the next step. With the `gh` CLI present, the footer reads `gh auth login for PR status`. On a machine without the CLI, it reads `install gh for PR status`.